**Initialization and authentication on iOS in Zoom's React Native wrapper**

Authentication on iOS in the Zoom Meeting SDK React Native wrapper uses a JWT. According to the Zoom plugin for Claude, a partner-built plugin in the anthropics/knowledge-work-plugins repository on GitHub, the wrapper's native iOS layer (the iOS bridge) initializes two things. One is the auth service, where the JWT is supplied through `sdkAuth`. The other, as the plugin's native bridge notes name it, is `MobileRTC`.